Twelve months for meetings and 1 month for participants are the two retention figures that matter when a developer looks back over Zoom usage for billing calculations. The participant period is by far the shorter one. Both figures are given by the minutes-calculation guide of the Zoom plugin, a partner-built Claude plugin in anthropics/knowledge-work-plugins, and both describe data held by the Zoom Reports API.